Kofi's contract at an architecture firm ends Friday, and his laptop goes to a new hire. He plans to sign out of Claude for Outlook, but the add-in saves approvals on the device and signing out leaves them in place. Before the handover, he does the following:

1. In Settings, turn off "Always allow mailbox search". This clears mailbox search only.
2. Select "Ask before edits" in the permission mode menu, in the row with the + button at the message box.
3. Select +, then "Connectors", and switch off each connector he allowed. A connector's "Always allow" choice is kept and returns if someone switches it back on.
4. If he chose "Always allow on this device" on the card about working across open Office apps, turn off "Let Claude work across files" in Settings. Claude asks again after someone turns it back on.